**Q: I've already drafted my skill, and honestly I'm not sure I want formal evaluations. I believe skill-creator lets me skip steps rather than starting from zero. Right?**

That's right on both counts. The `skill-creator` skill in the anthropics/claude-plugins-official repository defines Claude's job as figuring out where the user is in the skill-creation process and jumping in at that point. Someone who arrives with a draft can go straight to the eval/iterate part of the loop, where the skill is tested, reviewed and rewritten.

Evaluations are optional too. The skill tells Claude to stay flexible, and gives the example of a user who says "I don't need to run a bunch of evaluations, just vibe with me". In that case Claude can work informally instead.